An operations manager at a small consultancy, Hana, has linked her AI assistant to one shared folder and is deciding whether hooking up more of the firm's apps is worth the setup effort.

One firm's experience points toward connecting more. Jackie Vullinghs, Partner at the venture capital firm Airtree, told Anthropic what Airtree found: "Claude Cowork's value scales with the number of systems you connect it to." Claude Cowork gives Claude access to local files and lets it complete tasks autonomously. Airtree connected it to Notion, Slack, Google Drive, Affinity, Gmail, Granola, Harmonic, Canva and Webflow, and Vullinghs also linked a personal CRM she built with Claude Code. By her account, the biggest wins came from surfacing information that had been siloed across those systems. The observation is Airtree's, drawn from its own rollout.